Raj, a systems administrator, wrote a script that launches Claude Code in a fresh project folder and redirects the output to a log file, so he can connect from a browser later. The process quits at once, and the error reads `Workspace not trusted`.

His script runs `claude remote-control`, which starts Claude Code Remote Control, the feature that connects claude.ai/code or the Claude mobile app to a local session. In a directory that isn't trusted yet, the command asks `Trust <directory>? [y/N]` before it starts. When its standard input or output isn't a terminal, it can't ask, so it exits with that error.

Raj runs the command by hand in a terminal, from that folder:

```bash
claude remote-control
```

Answering `y` at the prompt saves the choice. This doesn't carry over for his home directory, where the answer isn't saved.